Selecting a connect button in Claude leads to one of two outcomes. For a service without sign-in, the link is made immediately and no further page appears. Otherwise the user lands on the service's own sign-in page, logs in, looks over the access Claude is requesting and grants approval. Desktop app users find that page in their browser, while claude.ai users see it load in the tab they were already using. This is the sign-in stage of adding a connector, Claude's link to an outside app or service.